**A tenant's follow-up question sits unanswered**

An apartment-hunting app has an agent on Claude Managed Agents that checks listings through a tool that takes several minutes. A user types "Actually, only show places that allow dogs" and sees nothing until the check finishes.

That silence is the default behavior. An ordinary tool call holds up the agent until the result arrives, and in that time the agent can neither answer nor do other work.

Async tools, a beta feature of Claude Managed Agents on select models, move the waiting elsewhere. The agent writes a short script that calls the listings tool, and the script waits for the result. The conversation continues in the meantime, so the agent can reply about dogs while the check runs. To get this, the developer sets `async_tools` to `{"type": "enabled"}` when creating the session and uses the `managed-agents-2026-04-01` beta header.